**What's the August 31, 2026 date about for Bedrock and Vertex?**

*I heard there's a cutoff for the thinking-block 400. We first used Claude Fable 5.1's predecessors on Bedrock well before then. Can we skip the fix?*

No. The date concerns the history-editing 400 that is possible when `prefix_mismatch_behavior` is unset, on models such as Claude Fable 5.1 and Claude Opus 5.5. On Bedrock and Vertex, that possible 400 applies to accounts and projects that first used Claude there on or after August 31, 2026. Earlier ones might or might not get it, so account age doesn't rule it out.

The fix is the same work on every account: stop changing the system prompt, tools or earlier messages after a thinking block is produced. On Claude Opus 5.6, the check already covers every account.